**Briefing: `memo_task.md` in the Research Desk workshop**

**What it is.** Anthropic's GitHub repository anthropics/cwc-workshops contains the Research Desk, workshop sample code (unmaintained, per its README) that uses Claude Managed Agents to build an equity research desk reading SEC filings. The README says a scheduled deployment turns the desk into a standing weekly memo, and `research-desk/prompts/memo_task.md` is the task prompt for that memo.

**What it takes as input.** Two template placeholders appear in the prompt. `{watchlist}` supplies the companies to follow. `{edgar_identity}` supplies the value used in the first step, which sets up access to EDGAR, the SEC's filing system:

```
export EDGAR_IDENTITY="{edgar_identity}"
```

**What tool it relies on.** For working with filings, the agent is directed to the `edgartools` package and told to use it the way its edgartools skill documents.

**What the memo must say.** The required content has three parts. First, the memo names the companies that filed since the last memo and explains what changed. Second, it identifies "the two or three themes moving across the watchlist." Third, it flags the existing desk notes, the per-company notes kept in the desk's memory, that have gone stale and should be refreshed next.

**The exception.** A week may pass in which no watchlist company has filed anything since the desk's notes were written. In that case the agent is instructed to state this in the memo and to keep the memo short.